A browser redirect to `localhost:8976` that will not load is expected when the Sentry sign-in for the Sentry autofix quickstart (anthropics/claude-quickstarts) runs on a remote machine; the fix is to copy that last URL into the terminal. On Sentry's approval screen, reached through a printed URL, two boxes stay checked: **Inspect Issues & Events** and **Seer**. The outcome is an `mcp_oauth` credential saved in the vault and probed, with the result shown on the `credential: validation status` line. The command behind this flow is `npm run sentry-login`.